An internal-tools developer at a hospital supplier asks for 50 results at a time when building a spending dashboard, gets back 112 rows, and suspects a bug. The behavior is expected from List Effective Spend Limits, the beta Claude API endpoint for Claude Enterprise organizations (Claude Console organizations are not supported). It pages by member, and the `limit` query parameter caps the number of members on a page, not the number of rows. Each member can have a row for several periods, and those rows are never split between pages, so a page may carry more rows than `limit`. The value runs from 1 to 1000 and defaults to 20.

```bash
curl -G https://api.anthropic.com/v1/organizations/spend_limits/effective \
    -d limit=50 \
    -H 'anthropic-version: 2026-10-21' \
    -H "Authorization: Bearer $ANTHROPIC_API_KEY"
```